Biomni's Claude-based agent plans its work through dynamic workflow composition: it creates input-specific, biologically meaningful step-by-step plans on the fly, without predefined templates. It analyzes genomics, proteomics, imaging and clinical data simultaneously. It also designs detailed experimental procedures and identifies connections between disparate research areas to generate novel hypotheses. Anthropic's customer case study lists these as parts of Biomni's generalist agent architecture.